**Q: Any downsides to installing learning-output-style?**

Two, and the plugin's README names both in an explicit warning: "Do not install this plugin unless you are fine with incurring the token cost of this plugin's additional instructions and the interactive nature of learning mode." The first cost is tokens, because Anthropic's learning-output-style plugin adds its instructions at the start of each session. The second is the interaction itself. Learning mode tells Claude to request code contributions from you at decision points instead of implementing everything automatically, so you have to be willing to write key parts of the code.